An investor bought a small business after the seller overstated its revenue, and her attorney is preparing a complaint. The claim-chart skill in Anthropic's claude-for-legal repository gives a baseline for fraud or intentional misrepresentation, from Restatement (Second) of Torts § 525 and CACI 1900. The elements are misrepresentation of material fact (or actionable omission), knowledge of falsity (scienter), intent to induce reliance, justifiable or reasonable reliance, and damages proximately caused by the reliance. The template adds that fraud must be pleaded with particularity under Fed. R. Civ. P. 9(b) and most state equivalents. If the seller stayed silent instead of lying, another caveat applies: some jurisdictions distinguish affirmative misrepresentation from omission, which is actionable only with a duty to disclose. The jurisdiction's own instruction or statute controls over this list.